**Our runners register through the self-hosted Agent Proxy, and one logged `refused the connection (no readable reply)`. Is that a separate class of problem from the usual can't-reach error?**

Treat it the same way. A runner that registers or polls through the self-hosted Agent Proxy can log that text or `on the way through the self-hosted agent proxy at`, and both call for the checks you would run on a runner that can't reach the proxy. Confirm that the proxy is running and that the runner resolves its host name and reaches its port. Verify that the port is the TLS port, that `tls.crt` or a TLS terminator's certificate names the host and is unexpired, and that the runner trusts both certificate authorities (CAs). Check too that the runner's CA and client certificate files are valid PEM and that the client key matches the client certificate.